**Q: Aren't llms.txt and the Claude API primer two names for the same thing?**

They are two separate resources, and together they make up what Claude Platform lists for AI ingestion, meaning material prepared for an AI model to read. The API primer for Claude ingestion, at https://platform.claude.com/docs/en/claude_api_primer, is a concise API guide meant for ingestion by Claude. The llms.txt file, at https://platform.claude.com/llms.txt, is a documentation index optimized for large language models (LLMs). Choose the primer when you want to hand Claude a short guide to the Claude API, and choose llms.txt when a model needs an index of the Claude Platform documentation.